**Tidying old chat turns and losing the cache**

Mei builds a language-tutoring app. To keep conversations neat, her code rewrites a student's earlier messages to fix typos before each new call. She has not touched the model, instructions or tools, but long conversations no longer reuse their cached prompt fully.

Cache diagnostics in the Claude Messages API identify this case. When her request supplies `diagnostics`, the response compares it with the request named by `diagnostics.previous_message_id`. A `cache_miss_reason` of type `messages_changed` means that `model`, `system` and `tools` all match, but `messages` differ in an earlier entry instead of only having entries appended.

```json
{"diagnostics": {"cache_miss_reason": {"type": "messages_changed", "cache_missed_input_tokens": 6400}}}
```

Her typo fix edits earlier entries, which is what this type describes. Leaving past turns as they were sent and only adding new ones at the end removes that difference.